An engineer who already has a part modeled in Autodesk Fusion may want many versions of it, each with different parameter values, while keeping the original file intact. Batch generation of that kind, starting from the existing model rather than from nothing and saving the results as new, clearly named documents, is the job of design-space-explore. That skill ships in the Claude for Manufacturing plugin, which lives in the GitHub repository anthropics/claude-plugins-official, and overwriting the base model is something it never does.